**What the `managed` label on a connector means**

Aryeh Mazur administers developer tooling at his company. A developer sends him a screenshot from Claude Code where one claude.ai connector carries the word `managed`, and asks whether the company's tool rules still apply to it.

They do. A connector is an MCP server added in claude.ai, and Claude Code labels it `managed` when the organization manages its authentication in claude.ai. The label appears in two places: the `/mcp` list and the `/plugin` manager.

The status describes who handles authentication. It has no effect on how Claude Code connects to the connector, and it doesn't alter how Claude Code applies the organization's tool controls. Aryeh can reply that the controls he set work for this connector just as they would without the label.